**Exact slash commands for the claude-api plugin?**

*Writing setup notes. Need the marketplace command and the install command for Claude Code.*

There are two commands, run in this order inside Claude Code:

```text
/plugin marketplace add anthropics/skills
/plugin install claude-api@anthropic-agent-skills
```

Watch the names when you copy them: the marketplace is added as `anthropics/skills`, while the install target ends in `@anthropic-agent-skills`. Readers who would rather skip the manual steps can ask Claude Code to do it:

```text
Install the claude-api plugin from the anthropics/skills plugin marketplace
```

Either route installs the `claude-api` skill, Claude's reference material for the Claude API, as a Claude Code plugin. The same skill is also bundled with Claude Code and works there without installation.